Ingrid writes training material for developers learning the Model Context Protocol (MCP). She has a quick question about the rebuilt inspection tool, a longer suggestion about its layout, and a wish to check overall progress a few times a year. Her plan so far has been to message individual maintainers.

The MCP Inspector V2 Working Group (WG) has established channels that cover all three needs. Its primary communication channel is `#inspector-v2-wg` on the MCP Discord, a natural place for her quick question. Async discussion happens in GitHub Discussions in the `modelcontextprotocol/inspector` repository, where she can post the longer suggestion without needing anyone online at the same time. Quarterly updates are posted to the WG's GitHub Discussions category, and reading those gives Ingrid a periodic view of Inspector V2's progress.